Word arrives that Anthropic has approved the AWS account of a sales-call coaching product. A product manager reads this as clearance for every customer in the account and asks engineering to switch on non-retention immediately, although some unchecked customers still send traffic there.

That reading is wrong. For zero data retention (ZDR) for end customers on Amazon Bedrock, the approval is about the AWS account, not about the end customers. Opting in requires two things: Anthropic has approved the account, and all traffic that isn't eligible has left it. After opt-in, ZDR covers everything the account sends to the models in AWS's program, so engineering checks and marks eligible customers and moves everyone else out first.

As for timing, approval can take a few minutes after the terms are accepted. If it takes more than an hour, contact the Anthropic account team.